For a research paper on automated grading of language-learner essays, a graduate student wants her methods section to name precisely which model produced the scores. Her script sends the short name `claude-haiku-4-5` to the Claude API, and a reviewer asks which version that actually is.

The short name is a convenience alias. On the Claude API it resolves to one pinned snapshot of Claude Haiku 4.5, whose full model ID is `claude-haiku-4-5-20251001`. A pinned snapshot is the dated, specific version of the model, and that dated string is the Claude API model ID for Claude Haiku 4.5. She can answer the reviewer by citing `claude-haiku-4-5-20251001`, and she can replace the alias in her script with the dated ID so that the code itself shows the snapshot it calls.